A freelance designer likes the landing page that Claude mocked up in Claude Design, except for the pricing block. She has been describing its location in chat, "the second box under the big photo," and would rather point at it.

Comments let her do that. To have Claude change one part of an artifact, the work it keeps open beside the conversation, she clicks Comment, clicks the spot, writes the request and keeps Send to Claude checked. Here she clicks the pricing block and writes, "Show three plans side by side."

The steps differ in a Claude Doc. When she wants one paragraph of her client proposal tightened, she selects the text, adds a comment and mentions @Claude in it.